**First week with Claude Managed Agents! I wrote a little summarizer as a Markdown file and pushed it up with Anthropic's `ant` CLI. What's the step that puts it to work?**

Start a Managed Agents session with it. The `ant apply` command (CLI 1.30.0 or later) creates and updates Claude API resources from files, and a session is how you run an agent that it created.

```bash
ant apply agents/summarizer.md
```

Once you approve the plan, the output lists the new agent's ID, such as `agent_011CYm1BLqPXpQRk5khsSXrs`. That ID is also recorded in `claude-lock.json`, the lockfile. Commit the lockfile so that later applies update this agent instead of creating another one. Then start the session from the `ant` CLI or a Claude SDK.